**Questions and answers about Circleback and Claude**

**Did Circleback start out committed to Claude?**
No. The meeting intelligence company tried multiple AI models and open-source alternatives first. What set Claude apart was quality rather than efficiency; in co-founder Kevin Jacyna's words, "Claude's writing feels more human and is nicer to read."

**What does Circleback do besides producing notes?**
Its custom automations act on what was said. They pick out feature requests, open Linear tasks, keep CRMs updated, and send product feedback to whichever teams should receive it.

**Has the product received outside recognition?**
Anthropic's case study says Circleback's overall quality and ease of use were named a top pick by TIME. The same case study credits Circleback, working with Claude, with saving customers hours a day, providing peace of mind, and helping companies move from siloed tools to a shared source of truth.

**Why does Circleback treat conversations as so important?**
Co-founder Ali Haghani argues that what people say in conversations is the most current picture of what is happening in an organization, more up-to-date than written documentation. That view drives the company's long-term vision of organizational intelligence beyond individual meeting notes, with Circleback as the default source of truth for organizations.

**What is the company working toward next?**
Jacyna said Circleback wants to keep building for larger teams, where content is categorized and surfaced "to the right people, at the right time." The company says it values Claude's nuanced understanding and reliable performance in pursuing that aim.